"Please set up Claude Code, thanks." That is the whole message Kwame, a platform lead at a ticketing company, received from the Claude Enterprise admin. He can't begin, because he doesn't know which teams are involved or what they work on.

An admin granting Claude Code should bring the platform lead two things: the list of groups getting Claude Code, and what each group's code touches. The work is divided between them. The admin decides which groups get Claude Code through role grants. The platform lead configures, in Claude Code's managed settings, which files, commands and network destinations it can reach for each group.

Kwame asks for both items. The admin replies that the checkout team and the data team are getting access, and describes what each team's code touches. With that, Kwame can have the boundary configuration ready when access turns on.